# How to turn Claude Tag off or on for one Slack workspace or channel

Claude Tag, which answers `@Claude` mentions in Slack, gives each workspace and channel its own admin page with two controls: an enable switch and a **Claude Tag version** setting. These steps use the switch. On the Team plan, a single switch on the **Slack** page normally replaces both controls, so the steps apply on the Enterprise plan and in Team organizations that show the per-page controls.

1. Go to `claude.ai/admin-settings/claude-tag`.
2. Under **Claude's access**, open the **Channels** tab.
3. Select the workspace or channel. You can search for a channel by name.
4. On the **General** tab, find the switch at the top. It reads **Enable Claude Tag in this workspace** or **Enable Claude Tag in this channel**.

**Switching it off.** Claude stops responding to @-mentions there. On a channel's page, that turns Claude off in the one channel. On a workspace's page, it turns Claude off in the workspace's channels, except any channel whose own enable switch is on. In both cases, members who have connected a Claude account can still use one-to-one direct messages.

**Switching it on.** The workspace or channel is routed to the **New** version, which is Claude Tag itself.

**Returning to the parent's value.** Click **Use inherited setting**, found under the switch, and the workspace or channel follows its parent again.